**Task budget on the Claude API: per request or per task? My agent makes several calls before it finishes.**

It applies per agentic turn, and one turn can cover several requests. The task budget (beta header `task-budgets-2026-03-13`, set as `task_budget` in `output_config`) is an advisory token allowance with a single countdown for that turn. A typical sequence starts with a request that carries the user message. Claude answers with a tool call and stops with `stop_reason: "tool_use"`. Your client runs the tool and sends the history back with the tool result appended, and this can repeat. The turn finishes when Claude stops with `stop_reason: "end_turn"`. Each of those requests draws on the same countdown, because a user message containing `tool_result` blocks continues the current turn instead of opening a new one.